The pre-draft gate is a checklist in the demand-draft skill of the claude-for-legal litigation-legal plugin, run before a demand letter is written. It has seven items: privilege filter, admission risk, accord-and-satisfaction, FRE 408 posture (FRE 408 being the federal settlement-communication rule), waiver scan, tone and factual accuracy. The skill's workflow tells Claude, "Do not proceed until each is engaged."